**Do I really need a second copy of the conversation?**

*Duplicating state feels wasteful. The Python tool runner for the Claude API obviously tracks the messages, so why would my streaming app store them as well?*

Your copy is the only route to recovery. Two limits of the Python runner (`client.beta.messages.tool_runner`, beta) make it so. It exposes no `params` read, which means you cannot pull the history out after a failure. A consumed runner also cannot be iterated again.

When unparseable tool input raises `ValueError` mid-stream, the fix is a new runner, and it needs a history from somewhere. Build that mirror as you iterate: append each assistant turn from `stream.get_final_message()`, and for turns that continue, append the result of `runner.generate_tool_call_response()` when it is not `None`.